Six failed checks in a row are enough for Zoom to disable a webhook, and those checks happen automatically at intervals of 72 hours. Both numbers are given by `webhook-server.md`, the Express.js example in the rest-api skill of the Zoom plugin in anthropics/knowledge-work-plugins. The file describes this periodic testing of an endpoint under the name webhook revalidation.